Switching Claude Code from an Enterprise Admin Console organization back to a personal account means going through login again and picking that account, which `claude auth login` starts. This happens in a terminal even for someone who works in VS Code. A developer who wants no sign-in left at all uses a different command, also from a terminal:

```text
claude auth logout
```